**Q: I'm new to the hookify plugin and want to write a rule myself. What does the file look like, and what goes in it?**

A hookify rule is a markdown file named `.claude/hookify.{rule-name}.local.md`. It opens with YAML frontmatter, the block of settings between `---` lines, and continues with a message:

```markdown
---
name: warn-dangerous-rm
enabled: true
event: bash
pattern: rm\s+-rf
---

⚠️ **Dangerous rm command detected!**

This command could delete important files. Please verify the path.
```

There are four key fields. `name` is the rule's unique identifier, `enabled` is true or false to activate or deactivate it, `event` says which kind of event the rule applies to, and `pattern` is the regex to match. The body below the frontmatter is the message that Claude sees when the rule triggers.